Something on your side has to sign the short-lived JWTs your back end presents in Claude Platform OAuth (beta) and make the matching public keys available as a JSON Web Key Set, or JWKS. `auth.claude.com` checks each client assertion against the keys registered for its issuer. The service doing the signing and publishing is your identity provider. You host it in your own infrastructure, and Anthropic never fills that role.